**Decision guide: where a file or document appears in a Compliance API chat message**

The Compliance API lets Claude Enterprise organizations retrieve claude.ai chats through the Get chat messages endpoint. Each returned message has three arrays for files and artifacts, but two kinds of output can sit outside them. Start from what you are looking for.

**Something the user attached.** Look in `files`. It covers uploads and text attachments such as PDFs, images, spreadsheets, documents and pasted text, in the form claude.ai stored them. Uploads typically sit on user messages.

**A file Claude handed over from a session in the cloud.** Check `files` on the assistant message as well, because that array can include such files.

**A file Claude produced with a tool.** Look in `generated_files`, which typically appears on assistant messages. PDFs, spreadsheets and slide decks created through tool use during the conversation are listed there.

**A versioned document such as code or Markdown.** Look in `artifacts`, which holds documents that the assistant generated or updated in that response. An entry carries `id`, `version_id`, `title` and `artifact_type`, for instance `text/markdown`.

**A code artifact.** An artifact created in a chat can instead be a code artifact, whose ID starts with `cart_`. These are absent from `artifacts`. Call the List code artifacts endpoint to get them, and expect no indication of which chat each one came from.

**A Research report.** A report from Claude's Research feature may have no entry in `artifacts`. When it is missing there, read the message's `content`, which holds the report's text.